After a call fails or a stream ends early on an Anthropic Python SDK message thread (beta), the next call should repeat whatever was supplied only to the previous one. The same goes for a call that passes a resumption token or disables `resumption`. The arguments concerned are the thread's per-call values, meaning those given on an individual call instead of on the thread or tool runner.